# Worked Example: Asking Claude for a Haiku from a Ruby Script

**Goal.** A developer wants a Ruby program that asks Claude for a haiku about autumn and prints the answer. The Anthropic SDK for Ruby suits the job, since it gives Ruby applications access to the Claude API.

**The call.** Requests go through `messages.create`, a method reached from the SDK's client object. This example fills in three keyword arguments.

*What to say.* `messages` is an array, and each element is a hash with two keys: `role` says who is speaking, and `content` carries the text. A single request from the user becomes:

```ruby
[{role: "user", content: "Write a haiku about autumn"}]
```

*Which model to use.* `model` can be given as a constant that the SDK defines under `Anthropic::Model`. The developer picks `Anthropic::Model::CLAUDE_OPUS_5_6`.

*The token setting.* `max_tokens` is set to `1024`, the value in the SDK's getting-started example.

**The finished program.**

```ruby
require "bundler/setup"
require "anthropic"

anthropic = Anthropic::Client.new

haiku = anthropic.messages.create(
  max_tokens: 1024,
  messages: [{role: "user", content: "Write a haiku about autumn"}],
  model: Anthropic::Model::CLAUDE_OPUS_5_6
)

puts(haiku.content)
```

**Getting the result.** `messages.create` returns an object, stored here in `haiku`. The reply is read from that object's `content`, which the last line hands to `puts`. The client takes no `api_key` argument in this program, so it uses the `ANTHROPIC_API_KEY` environment variable.